**Q: We want a live dashboard of Zoom meeting activity, and we'd rather not open a public URL for Zoom to call. Am I right that WebSockets are the fit here?**

Yes. In the partner-built Zoom plugin for Claude, the guide "Retrieve Meeting Details and Subscribe to Events" lists Zoom WebSockets as best for real-time dashboards with no exposed endpoint. It gives them low latency and medium setup complexity, a step up in effort from webhooks, which it rates low. Their scope is account-level, so the connection carries events for all meetings in the account.

The guide's skill chain for low-latency monitoring, meaning the sequence of plugin skills to use, is `zoom-rest-api` → `zoom-websockets`. You get the meeting first, then filter the WebSocket events down to the one you care about.